**Who actually gets the EDR sensor option for Claude Cowork? Which plans and platforms?**

The ability to run an endpoint detection and response (EDR) sensor in Claude Cowork's local virtual machine is a beta feature for Team and Enterprise plans. It works with Claude Desktop on macOS and on Windows. Organizations whose Claude Desktop is connected to Amazon Bedrock, Google Cloud Vertex AI, or Microsoft Foundry can use it as well. In every case it applies to the virtual machine on the user's own computer, and Cowork sessions in the cloud are outside its coverage.